**Does Claude Desktop honor forwarding and `RemoteCommand`?**

*My host entry forwards my agent and a port, and it uses `RemoteCommand` to drop me into a container. I assumed Claude Desktop would behave exactly like my terminal. Am I wrong?*

On those points, yes. Claude Desktop generally uses your SSH config when it opens an SSH session to run Claude Code on a remote machine, but two things differ from `ssh` in a terminal.

First, Desktop switches off agent forwarding, port forwarding and X11 forwarding on its connection to the remote machine. Second, it skips `RemoteCommand`, so that setting won't take the session into your container. With agent forwarding off, commands such as `git push` need a credential set up on the remote machine.